An hour into co-writing a novel, an author flips the writing app's setting to British spelling. The developer needs Claude Opus 5.6 to treat that as a system instruction while the cached chapters discussed so far stay cached.

A mid-conversation system message fits. It is a message with `"role": "system"` added at the end of `messages` in the Messages API, in place of an edit to the top-level `system` field. All content ahead of it is unchanged, so the existing prompt cache entry still matches, and the new message is the only part of it handled as fresh input.

```json
{"role": "system", "content": "Use British spelling from here on."}
```

The instruction applies from that position onward. The feature is stable on the Claude API, Amazon Bedrock, Claude Platform on AWS, Google Cloud and Microsoft Foundry; on Bedrock's `bedrock-runtime` it works through InvokeModel only, not Converse.